`vnc_computer.py` and `vnc-computer.ts` are the Python and TypeScript versions of the example driver in Anthropic's Computer Toolset Quickstart. A driver is the code that runs the model's desktop tool calls. This one subclasses the Anthropic SDK's abstract computer toolset and is a few hundred lines long. It drives one desktop over VNC using raw RFB, the VNC protocol, and implements ten of the toolset's tools. According to the quickstart's README, it shows the interface and is not production code.